**Cancel rather than continue when the checkbox is absent**

Finishing the Claude Console's **Connect storage** dialog box without **Use this storage destination exclusively for one of your customers** would connect the bucket with no user profile. That profile can't be supplied afterward, and other customers' data can end up in the bucket. When the checkbox doesn't appear, back out and register the customer's Enterprise Frontier Safeguards (EFS) bucket by putting their profile ID in `user_profile_id` on the Admin API's `POST /v1/organizations/external_storage`.